**What to ask the operator before creating a session**

Find out two things about your self-hosted Claude Managed Agents server before you write session-creation code: does it use a model gateway, and does it use Amazon Bedrock in AWS GovCloud? A yes to either means omitting one feature from sessions. With two noes the feature can be included, and the agent will make every call directly instead of writing a script. The feature in question is async tools.